**Worked example: auditing a vulnerability-detection eval**

Consider a hypothetical eval in which a model reads code and reports any vulnerabilities, and some tasks have none. The harness records a single pass/fail value. This walk-through applies the Phase 1 audit checklist of the eval-audit-and-sweep skill from Anthropic's "Picking the Right Model" workshop.

Claude first traces how the grader treats an empty finding. Suppose that the statement "there are no vulnerabilities in this code" and an empty response both receive the label "none". The checklist flags exactly this: asserting a negative differs from failing to answer through an empty response, a crash, a truncated stream or unparseable output. On the clean-code tasks, a model that errors every time would score the same as one that analysed each case and correctly found nothing. The checklist says to look for this especially in detection, classification and retrieval evals.

Next come the tasks that do contain a vulnerability. Suppose a timeout or sandbox crash is stored as `passed=False`. That mixes infra failures with real misses and contaminates the headline number, as silently scoring them "pass" would. Claude suggests a separate status or error field, so those trials can be filtered, counted and retried, leaving a pass rate built from scorable answers only.

Claude then asks whether the harness was ever run on an oracle expected to score near 100% and on a random or null baseline expected to score near chance. If the oracle fails, the harness or grader is broken; if the baseline passes, the grader is too lenient.

Finally, suppose only final scores were kept. Nobody could tell which past "none" results were crashes. The checklist asks for every message, tool call, result and error to be persisted per task, along with the grader's own inputs and outputs, and ranks this as the highest-leverage habit for debuggability.